Late on a Friday, a site reliability engineer named Hana tries to let Claude reach a new monitoring service from the command line. Her curl command comes back with status 400, and retrying changes nothing.

The command targets Create Bundle Credential, the beta Claude Tag endpoint at `POST /v1/organizations/claude_tag/bundles/{bundle_id}/credentials`. A Bundle, identified by an ID that starts with `capp_`, holds credentials: secrets that Claude Tag adds to the requests that sessions send to outside services. The response body's `error.details.error_code` field says `bundle_on_call`. Claude Tag returns `bundle_on_call` with HTTP 400 when the Bundle is managed in claude.ai and can't be changed through the API. Editing the hosts or the token in her request will not help. Hana has to work with this Bundle in claude.ai, where it is managed.